# Financial Modeling in the Initiating-Coverage Skill

Anthropic's anthropics/financial-services repository on GitHub includes an equity-research vertical plugin, and that plugin contains a skill called initiating-coverage. Task 2 of the skill, Financial Modeling, gives Claude two jobs. It extracts a company's historical financials, and it builds a comprehensive Excel financial model with projections and scenarios.

The deliverable is an .xlsx workbook organized around six essential tabs:

1. Revenue Model
2. Income Statement
3. Cash Flow Statement
4. Balance Sheet
5. Scenarios
6. DCF Inputs

Work cannot begin without company financial data. For a public company, that means the latest 10-K (the annual report) and recent 10-Qs from SEC EDGAR. For a private company, financial statements or estimates from available sources serve instead. A user may also hand over historicals already extracted, provided they hold three to five years of clean income statement, cash flow and balance sheet data. The company research produced in Task 1 is optional business context. When the input check fails, the skill instructs Claude to stop and obtain financial statements, a 10-K or equivalent, before going further.

History then feeds the forecast. Three to five years of actual results are entered directly into the Income Statement, Cash Flow Statement and Balance Sheet tabs, with historical years in columns and projected years following them. Trends drawn from those actuals inform the projection assumptions: revenue CAGR, margin progression, OpEx leverage, working capital patterns and CapEx as a percentage of revenue. According to a note in Step 1, the assumptions are documented inside each tab as blue text inputs, not gathered in a separate tab.